**Blocking doesn't hide Code Mode output**

*My `PostToolUse` hook returns `"decision": "block"` when it spots a token. That keeps Claude from seeing the output, so I can skip the redaction, yes?*

No. A block alone leaves Claude reading the original output. In Claude Code's experimental Code Mode, a hook that matches `REPL` (the tool running Claude's JavaScript) must print the redacted copy of `tool_response` as `updatedToolOutput` in the same JSON as the decision:

```json
{
  "decision": "block",
  "hookSpecificOutput": {
    "hookEventName": "PostToolUse",
    "updatedToolOutput": {
      "code": "(await $`cat notes.txt`.text())",
      "result": "deploy token: REDACTED",
      "stdout": "",
      "stderr": "",
      "toolsUsed": ["Bash"]
    }
  }
}
```